**Arguments and output of `anthropic_beta_bedrock_memories`**

The `anthropic_beta_bedrock_memories` data source of the Anthropic Terraform provider lists memories from a memory store. Besides the required `memory_store_id`, it accepts five optional arguments: `betas`, `depth`, `max_items`, `path_prefix` and `view`. What it fetches comes back in `items`, a read-only attribute list that the configuration reads rather than sets.

```hcl
data "anthropic_beta_bedrock_memories" "example" {
  memory_store_id = "memstore_..."
  depth           = 1
  max_items       = 0
  path_prefix     = "/notes/"
  view            = "basic"
}
```